**Planning Memo: What Auditing Our Support-Bot Eval Will Cost**

Our Claude API support bot has an eval of 1,500 cases, and its first full paid pass, in which every case is run against the model, is scheduled for next week. An eval health audit belongs before that pass, and again before round 1 of any hillclimb (iterative tuning against the eval's score). The case-set part of the audit breaks down as follows.

**Script over all cases (Tier 1).** This is a short program and it is cheap. It loads all 1,500 cases and reports the exact- and near-duplicate rate, category balance, prompt-length and expected-answer-length distributions, schema validity, missing-field counts and plainly malformed rows. Because it is exhaustive, skew, duplicates, truncation and broken rows surface however large the set grows.

**Human reading time.** Alongside the close read of a sample (Tier 2), one of us should open a handful of raw cases and read them directly. A second pair of human eyes finds problems that no checklist does.

**Per-case LLM auditor (Tier 3).** This tier is for sets beyond a few hundred items, so ours qualifies. Each case gets one isolated model call with a tight audit prompt, the call returns a structured verdict, and the verdicts are aggregated. For N cases the cost is roughly N cheap-model calls, which means about 1,500 calls here. Since it spends money, it needs approval with a dollar estimate before it runs.

**Why fund this.** When an eval reports something startling, the cause is usually a bug in the eval and not a property of the model. An hour of auditing up front routinely saves days of pursuing phantom differences.